An advisor call in Claude Managed Agents (beta, `managed-agents-2026-04-01`) is how an agent's working model gets guidance from a more capable second model, the advisor, during a turn. The call has three steps, all handled by the platform. First, the conversation so far is put in front of the advisor model. Next, the advisor's guidance is returned to the working model at the point where the call was made. Finally, sampling on the working model continues from there.